Grace manages tooling for a data team that just created a new repository on github.com. She wants teammates to ask Claude about it from their shared channel, where sessions run on the company's own machines.

Those are Claude Tag channel sessions in a Claude Code self-hosted environment (public beta on Team and Enterprise plans), and the channel needs its own access to the repository. The runner's git credentials don't provide it.

1. Install the Claude GitHub App on the GitHub organization or account that owns the repository, and include that repository in the installation.
2. Have an Owner of the Claude organization who also owns the GitHub organization link it to the Claude organization.
3. Have an Owner of the Claude organization, or someone with the Claude Tag Admin permission, grant the repository to the channel.

Grace then starts a new thread and names the repository in her first message.